**Glossary: the vocabulary of a Managed Agents event loop in Ruby**

The terms below belong to Claude Managed Agents as exposed by the `anthropic` Ruby gem under the `client.beta` namespace. A session is a run of an existing agent in an environment, and your code exchanges events with it.

**`stream_events`.** `client.beta.sessions.events.stream_events(session.id)` opens the session's live server-sent events (SSE) feed, which you read with `stream.each`. The feed carries only what happens after it opens, so call it before sending the `user.message`.

**`send_`.** All three outgoing events in this glossary travel through `client.beta.sessions.events.send_`, which accepts the session ID plus an `events:` array of hashes. The trailing underscore is part of the method name.

```ruby
stream = client.beta.sessions.events.stream_events(session.id)
client.beta.sessions.events.send_(
  session.id,
  events: [{type: "user.message", content: [{type: "text", text: "List the failing specs"}]}]
)
```

**`user.message`.** An outgoing event carrying your text to the agent, as shown above.

**`user.tool_confirmation`.** An outgoing answer to a tool call that paused for approval. It names the paused event in `tool_use_id` and states the decision in `result`.

**`user.custom_tool_result`.** An outgoing event holding a custom tool's output. Its ID field is `custom_tool_use_id`, which refers to the `agent.custom_tool_use` event, and its payload is `content`. It is sent only for a call that was not denied and, if marked `ask`, was confirmed first.

**`event.type`.** On a received event this is a Symbol. Match `:"agent.message"`; the String `"agent.message"` is the wrong comparison. Symbols also appear in `event.evaluated_permission == :ask` and `event.stop_reason.type == :requires_action`.

**`agent.message`.** The incoming event that holds the agent's text. Each block in `event.content` exposes `block.text`.

**The `else` branch.** The last arm of the `case` statement, where event types your loop has no use for are ignored.